An admin who wants to roll out Claude inside Excel, PowerPoint, Word, and Outlook works through the Microsoft admin center. Microsoft AppSource is where the add-ins are deployed from. Anthropic describes this route for its four add-ins, named Claude for Excel, Claude for PowerPoint, Claude for Word, and Claude for Outlook.